**Does the "serve all end customers" rule carry over to Claude Platform on AWS, or to ZDR?**

*Our offering is non-promptable: the product enforces limits on what Claude is told and returns. I know Enterprise Frontier Safeguards (EFS) on Claude Platform lets us serve all our customers. Same everywhere?*

Don't assume so. For a non-promptable offering, who has to be eligible depends on what you offer and where you offer it.

For EFS on a cloud platform, a category that includes Claude Platform on AWS, begin with Anthropic's requirements for promptable and non-promptable offerings, which hold the rules for EFS.

Zero data retention (ZDR), offered on certain models, takes a different route. Ask your Anthropic account team how the eligibility check applies to your non-promptable offering.